**Task content (Claude Code skills)**

Task content is the type of Claude Code skill material that gives Claude step-by-step instructions for a specific action. Deployments, commits and code generation are typical examples. The steps go in the Markdown body of the skill's `SKILL.md` file. Skills of this type often cover actions that you want to start yourself by typing `/skill-name`, a slash followed by the skill's name, instead of leaving the timing to Claude.